**How to run and read a smart report in Claude Enterprise**

A smart report is a Claude Enterprise feature that analyzes how a team works in Claude. These steps follow Anthropic's October 2026 description of it.

1. **Set the scope.** Choose three things: the team, the date range, and the products to include.
2. **Let Claude do the analysis.** Claude works from a sample of the team's transcripts and sorts the work it finds into groups called workstreams.
3. **Review each workstream.** The report gives the spend for every workstream and the deliverables that were produced. It also names the most common points of friction, for example a missing connector or a failed tool call.
4. **Go through the recommendations.** These arrive as one consolidated list per report. Among them are recurring workflows that could be turned into skills and rules to add to your code repository.
5. **Pass findings along.** Any finding can be shared as an artifact with the people who are able to act on it.
6. **Ask your own questions.** Beyond the standard contents, a report answers custom questions about model usage and cost.
7. **Save what you will need again.** Admins can store their questions and custom insights as templates, which can then be reused in future reports.

Step 2 is worth remembering while reading the results, because the analysis rests on a sample of transcripts. Steps 6 and 7 work together: a question about cost that proves useful in one report can be saved once by an admin and applied to later reports.